**Setting server-evaluated permissions from C#, Go, Java or PHP**

To have the server evaluate each tool call in Claude Managed Agents from a typed SDK, you need C# 12.48.0, Go 1.72.0, Java 2.63.0, PHP 0.48.0 or later. Projects on earlier versions can move up, or construct the request with cURL or `ant`. Supported releases express the `auto` policy through a dedicated type, which in Go is an arm of the `PermissionPolicy` union:

```csharp
PermissionPolicy = new BetaManagedAgentsAutoPolicy()
```

```go
OfAuto: &anthropic.BetaManagedAgentsAutoPolicyParam{}
```

```java
.permissionPolicy(BetaManagedAgentsAutoPolicy.builder().build())
```

```php
permissionPolicy: BetaManagedAgentsAutoPolicy::with()
```